**Q: I changed a sandbox option with `/sandbox` in Claude Code and it threw an error. Can that command actually fail, and what errors should I expect?**

It can. Bash sandboxing limits where Claude's shell commands can write and which hosts they can reach, and the `/sandbox` command can fail to save a change to those settings. Three errors to recognize:

* `Sandbox settings can't be changed here`: `sandbox.enabled`, `sandbox.autoAllowBashIfSandboxed`, or `sandbox.allowUnsandboxedCommands` is set in managed settings or with the `--settings` flag.
* `Sandboxing needs WSL2`: the fix is to move your Linux distribution from WSL1 to WSL2.
* `Sandbox settings not changed`: Claude Code couldn't save your change to `.claude/settings.local.json`.

Each message has its own fix, so note the exact wording before you start troubleshooting.